A dental-supply wholesaler runs its reorder agent with Docker Compose and gives agents signed tokens. For the upgrade, the developer has unpacked the new release into a fresh folder, which holds neither the signing key nor the mount line that she added by hand earlier.

Self-hosted Claude Managed Agents on Docker Compose keeps the key that signs agent tokens in the `agent-identity` directory. A deployment that uses agent identity carries it forward on every upgrade, while the old release is still running. First, copy the directory into the new Compose directory with `cp -a`:

```bash
cp -a <old-compose-dir>/agent-identity <new-compose-dir>/
```

Put `sudo` in front if root owns the directory. Second, repeat the `volumes:` edit in the new `docker-compose.yml`, since the edit made to the old file is not in the new one.